Applying a flat 10% of base input price to all cached reads gives the right number for Claude Opus 5 ($0.50 per million tokens on a $5 base) and overstates it for eight other models. The share is 5% on Claude Opus 5.6, Opus 5.5, Sonnet 5.6, and Sonnet 5.5, and only 2.5% on Claude Fable 5.2, Mythos 5.2, Fable 5.1, and Mythos 5.1. The prompt caching read rate therefore has to be looked up per model.